**Two small kinds of traffic that can smuggle data out of a sandbox**

A ping and a DNS lookup can each carry data out of a sandbox pod, even with the internet blocked. On a Kubernetes install of self-hosted Claude Managed Agents, pings are a risk under every `egress.mode` if the network plugin lets them past network policies, so test that they are blocked. Lookups are a risk when a policy hands cluster DNS to every pod. For `closed` and `gateway` modes, leave pods with the label `anthropic.com/role: sandbox` out of such a policy. Finish both jobs before `closed` sandboxes host real work.